Auction houses want lot summaries on screen while bidding is still open, so a startup serving them runs its Claude requests in fast mode. The team has also arranged for another model to pick up any request that gets refused. During capacity planning, nobody can say how quickly that second try will run, and the spreadsheet simply copies the first try's figure.

The second try is a fallback attempt, and Claude Platform has rules for which speed a fallback attempt runs at when fast mode is involved. What to set is given separately for each way of falling back.

The team first identifies which way it uses. Server-side fallback works through the `fallbacks` request field, and client-side fallback works through SDK middleware. The engineers then look up the fast mode rule for the fallback attempt's speed and apply the setting listed for their way of falling back.